Ingrid, a site reliability engineer at a bicycle rental service, is writing a runbook for teammates who set up the company's own Cloud Storage buckets for Claude on Google Cloud's Agent Platform. One step remains blank: what to look for when a bucket does not pass verification.

The Claude API's beta Google-managed project Data Controls API has an object for that case, `BetaGoogleManagedProjectStorageFailedCheck`. It belongs to the storage side of the API, where the customer-owned storage control sets a Cloud Storage bucket for each region. Each such object describes one check that a verification attempt failed.

Because the object stands for a single check, Ingrid words the step carefully. Her runbook tells the reader to treat a `BetaGoogleManagedProjectStorageFailedCheck` as one failed check from a storage verification attempt, and to record it as its own line in the ticket.